One engineer on a subtitle-timing product has a theory: if a fixed reasoning allowance is on its way out for Claude Sonnet 4.6, serving the model through Google Cloud or AWS might sidestep the problem.

It doesn't. Extended thinking, the Messages API setting `thinking.type: "enabled"` with `budget_tokens`, is deprecated for Claude Opus 4.6 and Claude Sonnet 4.6 on Amazon Bedrock (bedrock-runtime), Claude Platform on AWS, Claude Models on Google Cloud (both Anthropic managed and Google managed) and Microsoft Foundry hosted on Anthropic. The Claude API gives those two models the same status. On those five offerings, only Claude Opus 4.5 and Claude Haiku 4.5 are marked available.

The useful change is to the request, not the cloud. To move to adaptive thinking, the recommended alternative, the engineer removes the budget, sets the type to `"adaptive"` and picks an effort level.